**When I @Claude in a Slack channel it acts as me, with my permissions, right? So a junior colleague tagging it would get less access than I do?**

No. In a Slack channel, Claude Tag works under its own identity rather than as the person who tagged it. The access it uses is attached to that channel's scope.

As the beta stands, Claude carries the channel's access no matter who is talking to it, so you and your junior colleague get the same capability in that channel. Claude Tag is in beta on the Team and Enterprise plans.

The behavior you describe is closer to Slack direct messages and the assistant panel, where Claude carries the member's own account capabilities.